**Protecting a CI host's Claude sign-ins from other people's sessions**

In an end-to-end test of a Claude Code self-hosted environment (Team and Enterprise plans, public beta), the runner can share a machine with the test script, and that machine holds Claude sign-ins. Sessions belonging to other people should be kept away from them. To arrange this, find the email address of the account that `claude -p` uses on the host and supply it at runner startup through `--lock-to-account <email>`.